**November 18 still shows `null` for connector auth users. Bug?**

*Get Connector Usage in the Claude Enterprise Analytics API. November 19 filled in when I re-pulled, but the 18th didn't.*

That matches the fix's cutoff. The connector fix, reported live on November 23, 2026, covered data for November 19, 2026 (UTC) and later and didn't recount earlier days.

In chats that the session counting change had reached (the gradual rollout of a new rule for when a chat counts as a session), `individual_auth_distinct_user_count` and `managed_auth_distinct_user_count` left out users who used a connector. After the fix, for most organizations, the counts included most of those users. Values could rise, and a number could replace `null`. Some users could still be missing.